A delivery truck rumbled past just as Claude spoke the translated directions, and Lucia, a hostel receptionist, could tell that her guest had missed them. A moment later a coworker walked up with an unrelated question that had nothing to do with the guest.

Live translation in the Claude mobile app has a control for each problem. To play a translation again, Lucia touches and holds it on the screen, then taps "Read aloud." She doesn't have to repeat herself. To mute while she answers her coworker, she taps the microphone button.

Live translation lets two people who speak different languages share one phone while Claude shows and speaks each translation. It is in beta on Pro, Max, and Ultra plans, in Claude for iOS (iPhone only) and Claude for Android.